Signed in to a gym chain's member portal, a class-booking agent would finish faster if Claude could run a snippet of code on the schedule page. The developer wonders whether a logged-in session changes anything.

It does. In the Claude API's browser use tool, the optional `javascript_exec` member executes Claude's code with the page's full privileges: cookies, storage and same-origin requests are all within reach. A session that holds a login is the wrong place for it, so this agent should leave the member at its default of disabled and rely on members such as `read_page`, `find` and `left_click`.

Where a session carries no credentials, enabling it still comes with three duties for the application that runs the browser. It keeps its domain allowlist in force, treats whatever value comes back as untrusted input, and logs the code that Claude emits.